An independent consultant named Tomasz has two jobs lined up for a manufacturing client. The first is a new SAP Fiori application that has to be created from scratch. The second is a set of changes to an application the client already runs. He wonders whether one AI-assisted tool is meant for both jobs or only for new projects.

The Claude plugin marketplace listing for the SAP Fiori MCP Server addresses this directly. It states the plugin's purpose as: "Build and modify SAP Fiori applications with AI assistance." By the listing's own account, then, building covers Tomasz's new application and modifying covers the existing one.

The plugin is an MCP server that supplies SAP Fiori development tools for Claude Code, so Claude Code is where Tomasz would use it. He can find the listing at claude.com/marketplace/plugins/sap-fiori-mcp-server.